One common failure in enterprise agent projects is an agent built for work that proves fully deterministic as soon as its rules are written down. The recommended approach is to assess each step of a process separately and to write code wherever deterministic rules suffice. Real processes are mostly mixtures: reviewing a claim typically combines deterministic steps, a handful of judgment calls, and much fetching and formatting. Both the warning and the recommendation come from Anthropic's forward deployed engineering team in "How Anthropic's engineers turn ideas into AI agents."